**Customizing a plugin skill in Claude Cowork**

A plugin skill in Claude Cowork, such as `/standup` from the Engineering plugin, is a starting point. You can customize it with your own practices and expertise, or save the work you have done in a task as a skill of your own. One prompt covers either route:

```
Make what we've done in this task so far into a skill, or edit the /standup skill with my feedback.
```

After a few minutes of conversation, the skill runs with your standards from then on.